**Self-test: four claims about dynamic workflows**

Dynamic workflows are a Claude Managed Agents (beta) feature. With `workflows` enabled in a `multiagent_20261001` block, an agent can write a workflow and start a *run*, in which other agents handle the pieces of a large job. Decide whether each claim is true before reading the answer.

**1. "Once `workflows` is enabled, the system prompt needs no change."**
False. The setting grants the ability to start runs, and the agent should be prompted to use it too. Always add a system-prompt line stating when to start a run.

**2. "An agent in a run knows today's date."**
False. A run's agents know neither date nor time. The prompt can say: "Take the current time inside the workflow and give the date and time to every agent." No `bash` tool is required, because the workflow can read the clock today, in UTC, although the API makes no promise about it.

**3. "Since reviews improve a run, a support agent should get a checker for each answer."**
False. The second-look review concerns the items of a run. An agent that answers one question at a time works out each answer itself, unless the user explicitly asks for a checker. Within a run, review costs about one extra agent per item, so it is dropped for cheap or fast jobs, and agents take several items each if the job could exceed the run's limit of 1,000.

**4. "On an SDK release without workflow types, a cast is an acceptable workaround."**
False. Don't cast the block or the `workflow_run.*` events, and don't silence the type checker. Upgrade the SDK, or else build the request through cURL or the `ant` CLI and note that an upgrade is pending.